**Command Channel and Live Stream Events in the Zoom Video SDK for Web**

The Zoom plugin is a partner-built Claude plugin kept in Anthropic's knowledge-work-plugins repository on GitHub. Its video-sdk skill contains an events reference for the Zoom Video SDK for Web, which documents command channel, live stream, far end camera control, subsession and whiteboard events, along with other groups. An event is a named notification from the SDK client, and an application listens for one by calling `client.on('event-name', handler)`, where the handler is the function that runs when the event fires.

Two events belong to the command channel. The first, `command-channel-status`, reports a change in the channel's status and hands the handler a `ConnectionState` value. The second, `command-channel-message`, fires when a message arrives on the channel. That message comes as an object with five fields: `msgid`, `senderId`, `senderName` and `text` are all strings, and `timestamp` is a number.

```typescript
client.on('command-channel-status', (payload: ConnectionState) => {});

client.on('command-channel-message', (payload: {
  msgid: string;
  senderId: string;
  senderName: string;
  text: string;
  timestamp: number;
}) => {});
```

Live streaming has a single event in the reference. When the status of the live stream changes, `live-stream-status` fires, and the handler's argument is a `LiveStreamStatus` value.

```typescript
client.on('live-stream-status', (status: LiveStreamStatus) => {});
```

The two status events share a shape, since each passes one typed value directly. Only `command-channel-message` among these three delivers an object whose fields the handler reads by name.